To check what Claude Code intends to do before it carries anything out, a user can look over its strategy first and let execution follow. Anthropic's introductory webinar "Claude Code: Foundations" names the Claude Code feature that serves this purpose, and covers it in its lesson on a first task: plan mode.